The Datadog connector, which lets users work with Datadog telemetry from Claude in natural language, is described as supporting more than individual questions. Its Claude marketplace listing says it can be used to run agentic loops, and it gives their purpose as helping a team keep a good observability and service management posture.